**For a clean restart of a half-finished turn, I keep the partial assistant blocks in `messages` so Claude has context, right?**

No, a restart drops them. Under the Resumable Messages beta on the Claude API (header `resumption-2026-10-08`), starting an unfinished turn again means sending the request with no resumption token and without any of that turn's blocks. Clear the turn's output from your display too.

If you want to keep the partial work, a different option fits: ask Claude to continue by preparing the turn and sending a `user` message after the complete blocks. One exception decides it for you: when the context window is full, shorten the conversation and start again.